# Errata for an internal wiki article on Claude API OpenTelemetry export

Four sentences in the draft were wrong. In the corrections, a destination is a place the Claude API sends spans, and Full content is the mode that adds model prompts and responses to them.

**Draft:** "Zero data retention customers can't use Full content."
**Correction:** They can. For Messages API requests, the API holds exported content in memory only, until it is delivered to the destination. Claude Managed Agents is a different case: it isn't eligible for zero data retention, and its retention is the same with or without OpenTelemetry.

**Draft:** "A HIPAA or FERPA restriction removes content from all spans."
**Correction:** When an organization has such a data-handling restriction with Anthropic, it applies to destinations. They send metadata alone, whichever content mode is selected, and they also omit refusal categories, `user.id` and the `custom_id` of batch requests. Spans that the Anthropic SDK emits are untouched.

**Draft:** "A span with too much content is discarded."
**Correction:** The span is kept and its content is shortened, by the SDK or the API, with `anthropic.content.truncated` set to `true`. The default ceiling is 0.75 MB per span. On request spans the system prompt and the earliest messages go first. On tool spans the cut starts at the end of the result, block by block.

**Draft:** "Every Console destination uses 0.75 MB until someone edits it."
**Correction:** That number is the default, with an exception. Selecting a partner platform as the **Provider** makes the Console set a limit that the partner accepts.